Two colleagues at a firewall-auditing vendor disagree about a rumor. One has heard of a gated sibling to Claude Fable 5.1, the model behind their product, and assumes it must be bigger and pricier. The other just wants to know how to get in.

The sibling is Claude Mythos 5.1. It offers the same capabilities as Claude Fable 5.1 and shares its specifications and pricing, so the figures of 1M context tokens, 128K max output and $10 / $50 per million input / output tokens carry over. What differs is who may use it: only organizations verified through Anthropic's verification programs, such as the Cyber Verification Program.

There are two ways to request access. The vendor can apply to the program that covers its use case, or it can contact its Anthropic, AWS or Google Cloud account team.